**`200` on an Artifact version download that fails midway**

A `200` from the Claude Compliance API's `GET /v1/compliance/apps/code/artifacts/{artifact_id}/versions/{version_id}` is sent before the body finishes, so an error after the download has started stops the body early under that status. This happens, for example, when a file stored compressed is too large once decompressed. Running past a time limit has the same effect, so a large ZIP archive can end early on a slow connection. For a single file with no `Content-MD5` header, the only sign is a transfer that aborts before its last chunk. Treat that download as failed.